**Getting a public URL for a Claude Agent SDK agent without running servers**

Some agents sit idle most of the day or see traffic in bursts, yet need an HTTPS endpoint right away. If a single bearer token generated per deployment is sufficient protection for a public URL, you can ship the existing Claude Agent SDK container image with remote builds and scale-to-zero and have no infrastructure to operate. The approach stops fitting under three conditions: tenants need real isolation, outbound traffic must be controlled at the network level, or a platform team insists on its own cluster. In the Claude Cookbook's Python hosting notebook, this is tier 2, Modal, between Docker and Kubernetes.